**A `400` about a beta value that never clears**

When a developer's Claude Code requests through an LLM gateway fail again and again with a `400` naming an `anthropic-beta` value, check whether the developer added that value in `ANTHROPIC_BETAS`. An unrecognized value set there is sent every time, and the fix is to have the developer delete the entry. For the advisor or tool search values, the gateway sees a different pattern, because those capabilities run their own retries. Both cases fall outside the general retry without a rejected beta value.